Logs from an insurance agency's quoting assistant show the same first step in almost every conversation: Claude hunts through a 90-tool catalog for `lookup_customer`, then for `get_policy`. The developer had hidden every business tool on the theory that hiding more always saves more.

With the Claude API's tool search tool, the recommended setup keeps the 3–5 most frequently used tools non-deferred. A deferred tool carries `defer_loading: true` and loads only after a search discovers it. A non-deferred tool is in context from the start, so no search is needed to reach it.

The developer counts calls per tool, picks the top four and removes the flag from each:

```json
{
  "name": "lookup_customer",
  "description": "Find a customer by name or policy number",
  "input_schema": {
    "type": "object"
  }
}
```

Rarely used tools, such as a flood zone checker, keep `defer_loading: true`. The search tool also stays non-deferred.